**Interrupting, undoing and changing permissions in Claude Code**

If Claude Code is heading the wrong way on a task and you want it to halt right now, press Ctrl+C. When the wrong turn happened a few messages ago and you would like to go back, tap Esc two times to bring up the rewind menu. And to change how often Claude asks for approval, for example moving into plan mode so it proposes changes before making any, press Shift+Tab to step through the permission modes.